"Who am I logged in as right now?" asks a developer of an astronomy-club observing planner. She has been grepping her shell startup files and opening JSON under `~/.config/anthropic/` to guess which credential her Claude API calls carry.

The `ant` CLI, Anthropic's command-line tool for the Claude API, answers directly:

```sh
ant auth status
```

The CLI can take its credential from several places, including an exported `ANTHROPIC_API_KEY` or `ANTHROPIC_AUTH_TOKEN` and a profile saved by `ant auth login`, and the first match wins. The status command reports which source won, which reveals a leftover variable overriding her profile. It also shows the active workspace, which explains agents, sessions or files that seem to be missing, because the API shows only that workspace's resources.

The command reports status only. Its exit code should not be scripted against as a health check.